**Can Claude Code's OpenTelemetry data tell me which commits it made, and on which branch?**

Yes, on Claude Code v2.1.269 or later with `OTEL_LOG_TOOL_DETAILS=1` set. When the Bash or PowerShell tool runs a `git commit` that succeeds, the `claude_code.tool_result` event for that call carries three attributes describing the commit:

* `vcs.ref.head.revision`: the commit SHA
* `vcs.ref.head.name`: the branch the commit was made on
* `vcs.ref.head.type`: the value `branch`

A commit made on a detached HEAD is the exception. In that case Claude Code omits `vcs.ref.head.name` and `vcs.ref.head.type`, so queries that group by branch should expect those two to be missing.